**Waiting for status "completed" on a Claude batch**

*My C# job checks `batch.ProcessingStatus == "completed"` before fetching Message Batches output. A colleague says that's the wrong word. Which value should I test?*

Your colleague is right: the value that signals completion is `"ended"`. With the Anthropic C# SDK you can compare `ProcessingStatus` directly against that string. Keep polling while the status is anything else, and call `ResultsStreaming` only after the loop exits:

```csharp
while (batch.ProcessingStatus != "ended")
{
    await Task.Delay(TimeSpan.FromSeconds(60));
    batch = await client.Messages.Batches.Retrieve(batch.ID);
}

await foreach (var item in client.Messages.Batches.ResultsStreaming(batch.ID))
{
    Console.WriteLine(item.CustomID);
}
```

An ended batch can still contain requests that errored, were canceled or expired, so inspect `item.Result` for each one.